**Q: Is omitting `speed` from a server-side fallback entry just shorthand for `"standard"`? A teammate says the two are interchangeable on the Claude API.**

A: They behave differently when the request uses fast mode (`speed: "fast"`). In server-side fallback, an entry names a model to try after a refusal. An entry with no `speed` is flexible: the attempt runs fast where fast mode is available on that model and has room, and at standard speed otherwise. An entry with `"standard"` has a single outcome, which is standard speed every time.

```python
{"model": "claude-opus-4-8"}                        # fast if available and has room
{"model": "claude-opus-4-8", "speed": "standard"}   # always standard
```

Write `"standard"` when a server-side fallback attempt must never run at fast speed.